Whenever a new model ships, Ingrid emails all staff at her architecture firm to tell them which one to pick, and few of them act on it. Her finance director, meanwhile, wants usage that is easier to forecast.

Claude Enterprise lets admins set the organization's default model, the one new conversations start with, at Organization settings > Models. There are two options.

"Anthropic recommended" updates automatically as new models ship, with no manual upkeep. Today that means Sonnet in chat and the unified Claude experience, and Opus in Claude Code and Claude Cowork. This option would end Ingrid's emails.

"Choose your own" sets a specific model as the org default and holds it there until an admin changes it. It suits organizations that want to standardize on a known model for consumption predictability, which is what the finance director is after.